**Claude Desktop v19.39161.7: support for Claude Opus 5.6 and Claude Sonnet 5.6**

Claude Desktop v19.39161.7, released on 2026-12-21, added support for two models: Claude Opus 5.6 and Claude Sonnet 5.6. The release notes carried one caution for third-party (3P) deployments, such as those on Amazon Bedrock, Vertex AI or Foundry. On those deployments, Claude Sonnet 5.6 works best with this version of the app, so the advice was to update computers before people select that model.